**`federated_actor` in Compliance API activity records**

`federated_actor` is one of the actor types that can appear on an activity returned by the Claude Compliance API endpoint `GET /v1/compliance/activities`. It represents an external identity asserted by a trusted provider, acting without an Anthropic-provisioned account or service account. Its `provider` object takes one of four types: `aws`, `azure`, `gcp` or `oidc`. Three further fields are optional and may be null: `subject`, `ip_address` and `user_agent`. The `subject` value is the provider's verified identifier for the caller, and its form depends on which provider asserted the identity.